To connect the IP management system Anaqua in Claude Code, a user adds the Anaqua MCP either to the config or through `/mcp`. A Claude Cowork user instead opens Settings, then Connectors, then Add, chooses Anaqua and signs in. These steps are the sample wording for a broader instruction: whenever a connector turns out not to be connected, Claude should tell the user how to connect it. The instruction appears in the cold-start-interview skill of Anthropic's ip-legal plugin, in the claude-for-legal repository.